**I'd like a "reasoning" field in my structured outputs schema so Claude shows how it got each answer. Any gotchas on the Claude API?**

Two. First, a schema field that asks for Claude's reasoning can itself lead to a refusal for reasoning extraction. A `reasoning_extraction` refusal isn't one to send to a fallback model: the declined turn has to be removed or rephrased, or the history cleared.

Second, a refusal of any kind outranks your schema. Structured outputs shape the response to the schema you supply, but a refused response might not match it, so a parser that assumes a match can fail. Test for `stop_reason: "refusal"` first, and parse only when the response wasn't refused.